After a year of experiments, freelance copywriter Oscar has lost track of the add-on workflows attached to his Claude Pro account. He doesn't remember which ones he made, which came built in, or which one handles client briefs, and he wants one of them out of play for now.

These add-ons are skills, and Customize > Skills in Claude lists all of them. The list includes Anthropic skills, which Anthropic creates, tests, and maintains, along with the custom skills Oscar uploaded. He can see when each skill was enabled or uploaded and read a brief description of what it does.

Beside every skill is a switch that toggles it on or off. Once Oscar disables a skill, it isn't available to Claude.